**Why Claude Code runners exit when the environment secret is rotated**

Expect interrupted sessions when replacing a possibly compromised secret in a Claude Code self-hosted environment (Team and Enterprise public beta). Revocation makes Anthropic turn away all orchestrators and runners that use the old value, on-demand runners from its work orders among them, so those runners shut down. The procedure follows the revocation of the suspect session's token: create the new secret, revoke the old one, then distribute the new one. An Owner performs the create and revoke steps on the environment's **Configuration** tab.